**"Unable to access your repository"**

"Unable to access your repository" comes from a thread in a Claude Code project, a thread being one task's session, and it means the thread's clone failed. There are three possible reasons. GitHub rejected the clone; no repository was found under the name the project has; or the thread was asked to start from a branch that doesn't exist. Projects are in public beta on the Pro, Max, Ultra, Team, and Enterprise plans.